**Q: I just found Anthropic's commerce-agents repo on GitHub. What kinds of businesses do the examples cover?**

The `examples/` directory of anthropics/commerce-agents holds four demos, each for a different line of business, which the repository calls a vertical. They are `retail/` (ACME), `travel/` (ACME Travel), `telecom/` (ACME Mobile) and `entertainment/` (ACME Tickets). ACME is a fictional company, so none of these brands is a real business.

Every demo runs both of the repository's agents over one catalog. One is the shopping agent, which a business embeds in its app for customers. The other is the merchant agent, which the business's staff use to run the back office. You don't have to pick one vertical for shopping and another for merchant work, since each of the four shows both.